Subject correct, scope correct, and still the cluster behind a tool-rental app can't authenticate while installing Claude's connection to its MCP server. Comparing settings side by side, the developer finds one difference: an `https://` prefix.

That prefix matters. In the Anthropic Helm chart for MCP tunnels on Claude Platform (research preview, access by request), the audience on the Workload Identity Federation rule must equal the chart's audience byte-for-byte, or authentication fails. The Claude Console's federation-rule form suggests `https://api.anthropic.com`, while the chart's default is `api.anthropic.com` with no scheme.

Either side can change. The developer can set the rule's audience to `api.anthropic.com`, or keep the rule and override the chart in `values.yaml`:

```yaml
api:
  wif:
    audience: "https://api.anthropic.com"
```